**Timeline: the life of an organization webhook endpoint under Terraform**

The `anthropic_beta_organization_webhook` resource of the Anthropic Terraform provider (`anthropics/anthropic`) manages an HTTPS endpoint that receives signed event requests. Its read-only attributes describe the endpoint at each stage it may pass through.

**Creation.** The endpoint's ID appears in `id`, and `created_at` gives the creation time in RFC 3339 format. Deliveries can start from this moment. Until the signing secret has been regenerated through the API and stored, the receiver cannot verify what arrives.

**Normal operation.** The `state` attribute says whether deliveries are sent, and its only values are "enabled" and "disabled". While the endpoint is enabled, `disabled_reason` is an empty string.

**A change.** The `updated_at` attribute, also in RFC 3339 format, shows when the endpoint was last changed.

**A deliberate pause.** Terraform does not change `state`, so a user who wants to disable the endpoint does so with the API. In this case `disabled_reason` remains an empty string.

**An automatic disable.** If Anthropic disables the endpoint automatically, `disabled_reason` says why. Enabling the endpoint again is also done through the API, not through Terraform.

**Replacement.** When Terraform replaces the resource, the result is a new endpoint with a new signing secret. The regeneration performed after the first creation has to be repeated, and this holds after every replacement.